**Briefing: Error Handling in the `zoom-general` Router**

The `zoom-general` skill of the partner-built Zoom plugin (anthropics/knowledge-work-plugins) ships a routing reference that models how a developer's prompt is assigned to a specialized Zoom skill. The router looks for signals, meaning keyword matches that indicate intent such as webhooks, OAuth or meeting embedding. Three expectations govern how it should behave on difficult input.

*Too little information.* A prompt that is unknown or low in signal stays with `zoom-general`, and the router asks one clarifying question. The reference's TypeScript example adds the question this way:

```ts
if (primarySkill === 'zoom-general') {
  needsClarification.push('Do you need SDK embed behavior, API resource automation, or event ingestion?');
}
```

*Contradictory information.* Signals that conflict are not supposed to cause a hard failure. The router still returns a decision, reports the conflict through warnings and preserves its guardrails. One such guardrail appears as a comment in the example code: "Hard guardrails: SDK embed/custom-video requests should not fall back to REST."

*Repeated input.* Routing should be deterministic. If the same normalized prompt is submitted twice, both runs should yield the same routing decision. The example code lowercases the query before matching keywords and then checks the signals in a fixed order to pick the primary skill.